`display_name`, `allowed_hosts`, `path_prefixes` and `auth` each behave in a defined way in a Claude Tag API credential update (beta, Claude Enterprise only). A field you omit stays as it is. A new `display_name` overwrites the name, and either list is overwritten in full. For `auth`, the credential type decides: `bearer` and `basic` have the entire object replaced, while `gcp_service_account_key` and `oauth2_jwt_bearer` have only the submitted fields changed, and `null` resets one that is optional.